If a data science team's workspace is drawing too many output tokens per minute from the Claude API, that figure can be capped, as can its input tokens per minute and its requests per minute. In the Claude Console, go to `platform.claude.com/spending/rate-limits`, choose the team's workspace from the **Workspace** dropdown, find the model in question and click **Edit** next to it. The values set there are workspace rate limits, and they cannot lift the organization's limits.